The Exporter.dev plugin, which appears in the Claude marketplace on claude.com, is credited on its listing to a maker named system operator, shown as "Made by system operator". The same listing carries the label "Anthropic verified". Exporter.dev is the plugin for searching and reading a user's Linear and Notion and seeing what changed, so the maker credit and the verification label both attach to that Linear and Notion plugin.